**Which release does the ticket actually require?**

A ticket on a restaurant menu-translation service reads, "Get us onto Claude API version `2026-10-21`." The developer who picks it up finds that the project's `@anthropic-ai/sdk` dependency still has a version number beginning with 0, and he wonders whether the newest release in that line would be enough.

It would not. Version 1.0.0 of the Anthropic TypeScript SDK is the first version to use `2026-10-21`, so no earlier release satisfies the ticket.

The reason lies in how the SDK picks its API version, the version that every Claude API request uses. Requests use whichever API version was current when the SDK's major version was released, and a new API version is reached by upgrading to a new major version. Anthropic's guide "Migrating to API version 2026-10-21" explains how to upgrade.